A Slack admin at a retail company gets two requests on the same morning. A small leadership group wants the AI assistant connected to a sensitive tool that only its private channel should use, and the wider staff want the assistant to reach a general resource from many channels.

Claude Tag, Anthropic's product for tagging Claude in Slack as @Claude, is added per channel, and admins decide which tools Claude can reach and read. That covers both requests. The admin can confine the sensitive connector to the single private channel, and can enable broader access for the specific tools and resources that the wider staff need.

These choices are not fixed. If a team's needs change next month, the admin can adjust access at any time from the admin console.